Undoing one latency change without losing the others is possible only if the changes were never bundled. Work on a Claude API application therefore proceeds change by change, or with a separate patch per change. A setting that exists purely to be timed belongs behind a flag or inside a test runner. Until a measurement has been taken, whatever was edited counts as proposed. These practices are part of the fixed ground rules of `/claude-api latency-optimize`, the latency subcommand of the claude-api skill.